An associate has spent an afternoon hunting for subscription links on the websites of several state attorneys general and has come up empty. He wonders whether he is missing something.

The reg-feed-watcher source catalog in Anthropic's claude-for-legal regulatory-legal plugin reached the same result for seven state bodies. As of its May 2026 URL check, no public RSS was located for the Attorneys General of New York, Illinois, Colorado, Connecticut, Virginia and Massachusetts, or for the New York Department of Financial Services (NYDFS). All seven are listed as HTML-only and carry the catalog's ⚠️ flag, which means verify before configuring.

For such pages, the catalog advises configuring the source as "manual" or setting up web-page change detection. New York gives him one more route: the New York AG's monthly archive at `ag.ny.gov/press-releases-for-month` is, in the catalog's words, "structured enough to scrape."